Where does a Python client learn which server to send its Claude API calls to when a custom address is wanted? The Anthropic Python SDK offers two places. The address can be written into the constructor, as in `Anthropic(base_url="http://my.test.server.example.com:8083")`, which makes it part of the program. It can also come from the environment, leaving the constructor without that argument. The names to remember are `base_url` for the constructor and `ANTHROPIC_BASE_URL` for the environment variable.